Six new customer success hires start on Monday, and their manager would like them working the team's way from the first day. Anthropic's guide "Deploying Claude across your organization" ties this to Level 4 of Claude Cowork adoption, which it defines as a curated, maintained bundle of skills, subagents and connectors that defines how a department works with Claude. A new hire who installs the department's plugin on day one starts at Level 2, the level of working with built skills, and skips Level 0 chat. The guide reasons that newcomers get the encoded workflows before they have had time to develop bad habits, so the floor for the whole team rises. Departments are meant to reach Level 4 in Months 4-6.